A developer adding calling features to a real estate CRM types "click to dial with Rivet" into a Zoom question router and is surprised to see authentication help attached, since he never asked for it.

This comes from `buildChain` in the example `zoom-general` router of the partner-built Zoom plugin, in Anthropic's knowledge-work-plugins repository. The function picks chained skills, which support the primary one, from the detected keyword signals `s`:

```ts
if (s.oauth || s.restApi || s.mcp || s.webhooks || s.websockets || s.phone || s.teamChat || s.virtualAgent) {
  chain.add('zoom-oauth');
}
if (s.rivet) chain.add('rivet-sdk');
chain.delete(primary);
```

His phone signal added `zoom-oauth`, and the Rivet signal added `rivet-sdk` as an optional server framework, with `phone` as primary. `chain` is a `Set`, so nothing repeats, and the primary is deleted to avoid redundancy. A prompt about OAuth alone gets `zoom-oauth` as primary and an empty chain.